Sunniva sells hand-dyed yarn online and is planning her autumn promotion. She has two questions: which search words shoppers are using on Pinterest right now, and whether the product ads she submitted last week have cleared review.

Both fall under `pinterest-ads`, one of six components in Social Ads by OG, a Claude marketplace plugin that works on live ad accounts. According to its listing, the component covers search trends and keyword volumes, which speaks to her first question. It also covers ad accounts, campaigns, ad groups, ads and shopping ads with their review status, which speaks to her second. Performance and targeting reports are included as well, so once the autumn ads are running she can look at results through the same plugin. New campaigns it creates start paused.